Starting a new session is the way to keep working when a session in a Claude Code self-hosted environment (public beta for Team and Enterprise plans) can't get its expired token renewed. Should the second session fail as well, find out whether the HTTP 400 came from your own proxy or gateway. When neither produced it, send the ID of the first session to your Anthropic account team. These steps apply to the warning `The server has refused to renew this session's access to the model`.